**Giving an analyst shared knowledge and a definition of done**

An analyst agent on a research desk needs access to what the desk already knows, and its work needs a standard to be graded against. Claude Managed Agents covers the first need by treating memory as a resource mounted with instructions, attached when the analyst's session is created. It covers the second with outcomes, where "done" and a rubric are described and the platform does the grading, starting from a `user.define_outcome` kickoff event. In Anthropic's Research Desk workshop, the memory store attachment is TODO 5 and the outcome kickoff is TODO 6.